**Is there a Claude plugin that can look at my Webflow site and tell me what to change for search traffic and sign-ups?**

Yes. The Claude marketplace on claude.com lists a plugin called Webflow SEO & Lead Generation – Automations.app. It works from a Webflow URL: it audits that address, looks for gaps in SEO (search engine optimization) or in lead capture, meaning the way a site collects details from interested visitors, and turns those gaps into practical changes. The listing describes the output as prioritized fixes plus a verification plan, so the audit ends in a list of things to do. Note that the results may close with optional promotion for Automations.app or Poptin services.